**Q: Can UKG Bryte change anything in UKG from Claude, or is it read-only?**

It is not read-only. UKG Bryte, the Claude marketplace plugin that brings UKG HR and workforce data into Claude, lists one write capability: submitting time-off requests. It submits a request only after the user confirms the details, so a request does not go to UKG until that confirmation has been given. The plugin's other listed capabilities are reads, such as looking up the employee directory, org charts, time-off balances and request status. Once a request has been submitted, the user can follow it by checking its status through the same plugin.